**Pagination in the Model Context Protocol (MCP)**

Pagination is the Model Context Protocol (MCP) mechanism for list operations whose result sets may be large. As described in the 2026-07-28 specification, it lets an MCP server hand back its results in smaller chunks, one page per response, and not as a single complete set. The list operations that support it are `resources/list`, `resources/templates/list`, `prompts/list` and `tools/list`.